**When a brand-new tunnel refuses MCP traffic**

Rejected MCP (Model Context Protocol) traffic on a tunnel that was just created is expected if the tunnel has no CA (certificate authority) certificate yet. The refusal lasts until one or more such certificates have been added. Every tunnel made with the Claude API's Create Tunnel endpoint, `POST /v1/tunnels`, starts out in this state. That endpoint belongs to the research-preview Tunnels API, which needs `anthropic-beta: mcp-tunnels-2026-06-22` and can change with no deprecation period.